**I've integrated plenty of APIs that send a bill after the fact. I figured the Claude API works the same way, so I'd build first and pay later. Is that how it goes?**

With usage credits in a Claude Console organization, the order is reversed. These credits are prepaid billing: you purchase them first, and then you use the Claude API. A new organization therefore needs its balance funded before you start, which involves giving information about your organization and use case and entering payment details. If your company needs monthly invoicing, that is something to raise with Anthropic directly by contacting them for further information.